`mcp_servers` (TypeScript: `mcpServers`) is the Claude Agent SDK option for MCP servers, which the SDK configures and authenticates in one place. Claude Managed Agents (beta) divides those two jobs between different objects. The servers themselves are declared on the agent. Their credentials are supplied separately, through a vault on the session, so a migration has to handle both halves.